**Q: Claude Resumable Messages is on, response stopped at `max_tokens`, no token came back. Is the turn dead?**

It isn't. Under Resumable Messages, the beta feature of the Claude Messages API with the header `resumption-2026-10-08`, a turn can stop without a resumption token (the value used to resume a paused turn) and still be continued.

With the feature enabled, every response carries `stop_details`. If it holds no `available` token, read `stop_reason`. When that is `max_tokens`, `server_timeout` or `pause_turn`, `stop_details.resumption` has a different type, such as `unavailable`. Other stop reasons need different handling: `end_turn`, for example, means the turn ends.

The steps for continuing a turn with no token are in the Resumable Messages troubleshooting guide, which also explains how to fix a request that fails:

https://platform.claude.com/docs/en/build-with-claude/resumption-troubleshooting